Watching a grid reflow at breakpoints is the job of a viewport-width slider, the control a design playground uses for responsive behavior. For deciding on the structure of a layout, the same kind of HTML explorer presents clickable cards, with options like sidebar-left, top-nav or no-nav. Both choices are prescribed by the design-playground template, a file in the playground skill of the Playground plugin in the GitHub repository anthropics/claude-plugins-official.